A backend developer named Tomás wants to package his team's advice on designing web interfaces so that it ships inside a plugin. He needs to know where the file goes and what must appear at its top.

The component schemas of the create-cowork-plugin skill, in Anthropic's anthropics/knowledge-work-plugins repository, call this component a skill. It lives at `skills/skill-name/SKILL.md` and is Markdown with YAML frontmatter. Two frontmatter fields are required. `name` is a string in lowercase with hyphens that matches the directory name, and `description` is a third-person string with trigger phrases. An optional `metadata` map takes arbitrary key-value pairs such as `version` or `author`. Tomás would save this as `skills/api-design/SKILL.md`, so that the directory matches the name:

```yaml
---
name: api-design
description: >
  This skill should be used when the user asks to "design an API",
  "create API endpoints", "review API structure", or needs guidance
  on REST API best practices, endpoint naming, or request/response design.
metadata:
  version: "0.1.0"
---
```